The Authorization Interest Group, or Auth IG, is the single chartered venue for authorization work on the Model Context Protocol (MCP). Its group type is Interest Group. Three kinds of participants come together in it: people who implement MCP, vendors of identity providers, and security practitioners. Its charter defines which authorization topics it handles and which belong to other MCP groups.